**Org-wide skills in Claude**

An org-wide skill is a set of task instructions that Claude admins provision for every user, so that it supports workflows across departments. A branding skill released by the design team is one example: once admins provision it, charts created by the Finance team follow the organization's branding guidelines. Other cross-department cases include performance review skills, which help managers draft self-reviews or compile peer feedback, and a company wiki built by connecting Claude to a knowledge base with skills that search and synthesize it.